A communications volunteer drafting a campaign statement is torn over whether to cast the company responsible for a hazard as the enemy. The Tahoe Lead Removal Project, described in an Anthropic case study on Claude, chose collaboration over confrontation with AT&T. Its mission statement read: "We don't blame AT&T, and they are not a villain in this situation. In reviewing the old Bell Labs Technical Journals, we developed a deep respect for the incredible technological innovation these cables represented at the time." The historical research, carried out with Claude, supported that stance. Instead of attacking past decisions, the team presented removing the lead cables from Lake Tahoe as completing a technological transition that began decades ago.